**This tag key accepts any value, so how can the Claude Admin API reject mine with `tag_value_archived`?**

A tag key that takes any value can still keep a list, and a value archived on that list is refused. That is the meaning of the `400` error code `tag_value_archived` in the project tags beta (beta header `ce-project-tags-2026-10-09`). Use another value.

Two similar codes describe other situations. `tag_key_archived` means that the key itself is archived. `tag_value_not_on_list` applies to keys that take only values on their list, when the value you sent isn't active there. With `tag_value_archived`, the key takes any value in general, and the problem is the particular value you chose.